**Where do I put a skill file for the Claude Agent SDK? Can I drop several `.md` files loose into one folder?**

Give each skill a directory of its own, and name the file inside it `SKILL.md`. The Claude Agent SDK treats Agent Skills (packaged capabilities that Claude invokes when relevant) as filesystem artifacts, with one `SKILL.md` per directory. A typical location follows this pattern:

```
.claude/skills/<name>/SKILL.md
```

So two skills called `pdf` and `docx` would live at `.claude/skills/pdf/SKILL.md` and `.claude/skills/docx/SKILL.md`. Loose Markdown files sharing one folder don't match that layout. The same structure applies whether your agent is written with the Python SDK or the TypeScript SDK.